Jonas added his team's plugin tests to the CI pipeline. Most cases score perfectly and one lands at 0.9, which the team considers good, but the build turns red on every commit.

The cause is a default in `claude plugin eval`, the Claude Code command (v2.1.269 or later) that scores a plugin against test cases. Its `--threshold` option defaults to 1.0, so the command exits 1 when any case scores below perfect. Jonas should set a threshold that matches the score the team requires. If they settle on 0.8:

```bash
claude plugin eval . --threshold 0.8
```

Meeting the threshold doesn't guarantee a passing exit. The command can still exit 1 when every case scored at or above it, for example when a case file failed to load or runs ended on an API error. A line on stderr then names the cause.